**Updating policy for a remote team with no device tooling**

Hana is the operations lead at a fully remote consultancy on a Claude for Teams plan. The company has no device management system, and whenever a Claude Code rule changes she emails everyone a new file and hopes they install it.

Server-managed settings replace those emails. They are organization policy that Claude Code pulls remotely, and they need no endpoint infrastructure to be deployed. Hana sets the policy in the claude.ai admin console. Claude Code fetches it at startup and refreshes it hourly during the session, so a developer who keeps a session open through the day still picks up her change.

Delivery through the claude.ai admin console requires a Claude for Teams or Enterprise plan, which Hana has. Server-managed settings work on all platforms and hold the highest priority among Claude Code's managed sources.